**Seeing which service accounts an organization has**

An administrator who wants an inventory of the service accounts in their own organization can get it from the Claude API with an HTTP GET request. The listing covers the caller's organization. The operation is named List Service Accounts, it belongs to the beta organization API, and its path is `/v1/organizations/service_accounts`. The request needs an `org:admin`-scoped OAuth access token, since an Admin API key is not accepted for it.